**Matching the product to the role for a customer-managed key**

The permission needed to configure customer-managed encryption keys (CMEK) with Google Cloud KMS depends on which Claude product is in use:

- **Claude Enterprise:** Owner or Primary Owner.
- **Claude Platform:** Organization Admin.
- **Claude Models on Google Cloud (Anthropic managed):** an IAM role instead of Organization Admin.

Users of the third product follow the Claude Platform prerequisites along with the ones that mention no product, and they reach the Claude Console through Google Cloud. The IAM role they must hold is `roles/claude.admin`.